**SpecSheriff strict flag: which skill changes it?**

The `spec-settings` skill does. SpecSheriff is a spec-anchored development plugin in the Claude marketplace, and `spec-settings` both shows and changes a group of settings that only an owner of the specification changes. Three settings belong to that group: the specification's approval status, its strict flag, and the extensions of the guidelines that the project has chosen. The strict flag is therefore an owner's setting, handled through `spec-settings` alongside the approval status and the chosen guideline extensions.